An education developer studying Anthropic's anthropics/k12-teacher-skills repository wonders how three leveled worksheets can carry identical questions while the teacher still gets notes on each one.

In the `k12-lesson-differentiation` skill, the English language arts mapping in `references/ela.md` handles this with the keys `shared.t1` through `tN` in `differentiation.json`. They hold the core reading and writing tasks shared by all tiers, one task per key. Each task is faceted, meaning it has one side per audience:

```
{teacher: "the difficulty and what to watch for, as a plain sentence", student: <the task>}
```

The `teacher` facet is a plain sentence on the difficulty and what to watch for. The `student` facet is the task itself. Each student material pulls tasks one at a time with this block:

```json
{"type": "from_shared", "key": "tN", "label": "N"}
```

Task text is identical on all three tiers and is never re-typed.